**When saved history differs from what was sent**

An application might add an environment note to a user message at send time but save only the user's own words. The following Claude API request then places different content ahead of the same thinking. On Claude models with preserved thinking, including Claude Haiku 5.5 and Claude Sonnet 5.6, that difference can invalidate the thinking and lead to a 400 error. The fix is to persist whatever context the code added as part of the message it was added to.